**Plotting a stored inventory dataset**

Turning an inventory dataset into a visualization is work for Claude's code execution tool, so the file has to reach that tool after its upload to the Files API. No single MIME type is tied to this route, which serves datasets and assorted other files. Developers used to wrapping a file ID in `source` should skip that wrapper here and put the ID at the top level of a two-field `container_upload` block in the Messages API request:

```json
{"type": "container_upload", "file_id": "file_011CNha8iCJcU1wXNR6q4V8w"}
```